The UI Toolkit runbook in the partner-built Zoom plugin for Claude (anthropics/knowledge-work-plugins) supplies two copy/paste validation commands for a Zoom UI Toolkit app. The first verifies that the token endpoint responds with JSON, and the second verifies that the app route is reachable.

```bash
curl -sS -i "$UI_TOOLKIT_BASE_URL/api/token"
curl -sS -i "$UI_TOOLKIT_BASE_URL"
```

The expected results are valid JSON for the token endpoint and valid HTML for the app route.